**Briefing: Chronograph's use of Claude Enterprise**

**The company.** Chronograph is a portfolio monitoring and analytics platform whose customers are institutional private equity investors. Anthropic's customer case study classifies it as a medium-sized financial services company in North America with 150+ employees, and names Claude Enterprise as the product it uses. According to the case study, Chronograph supports more than $4 trillion in client capital and serves a majority of the largest General Partners and Limited Partners globally.

**Adoption.** Two figures in the case study measure different things. Employee adoption of Claude reached 100% across all 150+ team members, and daily active usage stood at 80%.

**Onboarding.** New hires at Chronograph previously took 2+ months to begin contributing. With Claude, the case study reports, they contribute in Week 2.

**Business effect.** The case study describes Chronograph's way of working as an AI-first operating model and says that it has become a competitive advantage in client pitches, with faster turnaround times and more responsive service. It also says that Chronograph handles more complex client needs and product development without traditional headcount scaling, which improves unit economics as the company grows.

**The CEO's view.** Charlie Tafoya, Co-Founder and CEO of Chronograph, said: "Claude has changed what's possible for a company our size." He added that he was especially pleased to see Claude's capabilities help junior employees ramp up and deliver impact beyond their traditional role boundaries.